**Worked Example: Tracking Sentiment During a Zoom Meeting**

Among the five use cases in the Zoom plugin's AI Integration guide (a partner-built plugin in Anthropic's knowledge-work-plugins repository), sentiment takes audio or a transcript as input and yields mood indicators. The other four are transcription (audio stream to real-time text), summarization (transcript to meeting summary), action items (transcript to task list) and translation (audio or transcript to multi-language output).

The guide's sentiment example works on transcript segments. It sends each one to OpenAI's `gpt-4` and requests a JSON object with a sentiment label, a confidence from 0 to 1 and a list of emotions.

```javascript
async function analyzeSentiment(text) {
  const response = await openai.chat.completions.create({
    model: 'gpt-4',
    messages: [{
      role: 'system',
      content: 'Analyze sentiment. Return JSON: {sentiment: "positive|negative|neutral", confidence: 0-1, emotions: []}'
    }, {
      role: 'user',
      content: text
    }],
    response_format: { type: 'json_object' }
  });

  return JSON.parse(response.choices[0].message.content);
}
```

A `SentimentTracker` class calls this function, adds each result to a history with its timestamp and text, and then applies one test:

```javascript
if (sentiment.sentiment === 'negative' && sentiment.confidence > 0.8) {
  this.emit('alert', { type: 'negative_sentiment', data: sentiment });
}
```

Suppose three segments return these results. A negative segment with confidence 0.9 raises the `negative_sentiment` alert. A negative segment with confidence 0.8 does not, because the value must be above 0.8. A positive segment with confidence 0.95 also raises nothing. All three still enter the history.

On timing, the guide aims for under 2 seconds of latency for sentiment and advises batching every 10-15 seconds. Live captions, by contrast, target under 500ms using streaming speech-to-text such as Deepgram or AssemblyAI.